"Claude said it doesn't know whether my lecture recording was saved," a teacher writes to the support team of a course platform. The platform's developer finds that her tool transcodes the recording before answering, which takes two minutes.

The platform's Connectors Directory connector receives files through File Uploads and Downloads (`io.modelcontextprotocol/files`), an experimental MCP extension. An upload takes two calls to the MCP server: the first returns the address to send the file to, and the second runs the tool. The server has 60 seconds to respond to each call, and that includes both calls of an upload. Past that, Claude can tell the user that it doesn't know whether the tool ran.

A second limit applies in a Claude chat: both calls and all their files must finish in about 200 seconds. Otherwise the upload fails, or Claude can give the same uncertain report. Her two-minute call breaks the 60-second limit.